**spec-init and spec-remove compared in the SpecSheriff plugin**

SpecSheriff is a Claude marketplace plugin made up of a component called Specsheriff that runs on the user's computer, three hooks (`PreToolUse`, `PostToolUse` and `SessionStart`) and seven skills. Those skills are `spec`, `spec-adopt`, `spec-doctor`, `spec-init`, `spec-remove`, `spec-review` and `spec-settings`. Two of them form a pair: `spec-init` sets a repository up when a project takes up the method, and `spec-remove` is its reverse.

| Item | `spec-init` | `spec-remove` |
|---|---|---|
| Git hooks | Sets them up | Takes them out |
| Plugin declared for every clone | Sets it up | Takes it out |
| Settings | Sets them up | Takes them out |

Beyond the three shared items, each skill's description has one detail of its own. The setup by `spec-init` also includes the repository's own guidelines naming the owner. The removal by `spec-remove` leaves the specification as it is, so taking SpecSheriff out of a repository does not alter that specification.

The owner also matters to a third skill, `spec-settings`. It shows and changes the settings that only an owner of the specification changes. There are three of these: the approval status, the strict flag, and the extensions of the guidelines that the project has chosen.